**Q: Model, effort, prompt wording: which one actually moved cost in Anthropic's retail agent search?**

Effort and model did. In the first tau2-bench retail search with the Claude API skill's `hillclimb` command (September 6, 2026, caching on), dropping Claude Opus 5 to `low` effort saved 17%, and switching to Claude Sonnet 5 at `low` brought the total to 61%. Each saving's predicted mechanism was confirmed. Prompt edits changed behavior without a durable gain. One edit had Claude Sonnet 5 look up orders after login instead of asking for an order ID, but the freed turn became another lookup turn, so cost stayed level. On that workload, the number of turns and the cached prefix re-read on each turn set the cost per task, and wording did not.